**Several callbacks in my Zoom Video SDK for Windows app end up subscribing to the same person. How do I keep track of who is already subscribed?**

Keep a map, as the Zoom plugin's `video-sdk/windows` skill recommends for lifecycle management:

```cpp
std::map<IZoomVideoSDKUser*, IZoomVideoSDKCanvas*> subscribedUsers_;
```

Route every subscription through one helper. The skill's `SubscribeToUser` returns immediately when the user is null or already has an entry:

```cpp
if (!user || subscribedUsers_.find(user) != subscribedUsers_.end())
    return;
```

After calling `subscribeWithView` on the user's canvas and storing the result in `ret`, it records the user only on success:

```cpp
if (ret == ZoomVideoSDKErrors_Success) {
    subscribedUsers_[user] = canvas;
}
```

A failed subscription therefore leaves the user out of the map.